**`config.py` in the Claude support chatbot**

`config.py` is the module where Anthropic's Python customer support example for the Claude API keeps three tool-related items: the model name, the `TOOLS` list of client-side tool definitions, and a placeholder implementation of the quote tool. The placeholder waits one second and returns 100, the monthly premium in USD, at the point where real code could call an HTTP endpoint or a database.

```python
import time

MODEL = "claude-opus-5-6"


def get_quote(make, model, year, mileage, driver_age):
    """Returns the premium per month in USD"""
    time.sleep(1)
    return 100
```